**Which Bedrock API do I call for a conversation summary?**

*Our stack talks to Claude through `bedrock-runtime`. I was about to set the compaction beta as an HTTP header, the way the Claude API examples describe it. Is that how it works here?*

Not on `bedrock-runtime`. There, on-demand compaction is available in beta through the InvokeModel API, and the beta value `compact-2026-09-04` belongs in the request body. On-demand compaction is the feature where your application sends the conversation with `"compaction": {"type": "summarize"}` and receives a signed `compaction` block holding a summary rather than a reply. The beta is required when you ask for the summary and on every later request that carries the block, so include it in the body of those follow-up InvokeModel calls too.